An on-call engineer at an online tutoring service wants sandboxes back before evening classes. The service uses self-hosted Claude Managed Agents, and its GKE cluster reached 1.37.2-gke.1325000 midway through the move from Agent Sandbox `v1alpha1` to `v1beta1`. She is about to set each CRD's `status.storedVersions` to `["v1beta1"]`, which records that version as the only one stored.

That fix carries a serious risk: it could leave every object of a resource type unreadable. Her next move depends on how far the migration got. The move includes a step that patches every sandbox, sandbox claim, sandbox template and warm pool so that each is stored as `v1beta1`. If that step patched every object while the cluster ran 1.36.3-gke.1767000 or a later 1.36 version, she can proceed. In any other case, she should ask Google Cloud support before patching the CRDs.